A marketing analyst at a software company spends the first hour of each week exporting signup counts, building a chart and pasting it into Slack. He wants that chart to appear on its own.

With Claude Tag in the channel, he pastes this message once:

```text
@Claude every Monday at 9am Eastern, post last week's campaign metrics as a chart: signups by campaign, week-over-week change, and a two-line note on anything unusual.
```

The message states the day and hour, the period covered, the chart format, the two measures and the length of the commentary. "Eastern" is there because Claude Tag schedules run in UTC and the timezone needs to be named. The recurring digest also requires the channel to have a data warehouse connection, such as Snowflake or BigQuery, so that Claude can run the queries behind the numbers.